**Can I reuse my Vertex AI feature checklist for Claude Models on Google Cloud (Anthropic managed)?**

Don't carry it over as is. Two offerings have nearly the same name. Claude on Google Cloud Vertex AI is the Google managed one, which Anthropic's docs call "Claude Models on Google Cloud (Google managed)". Claude Models on Google Cloud (Anthropic managed) is a distinct offering.

Feature availability for the Anthropic managed offering is described on its own, apart from the Vertex AI availability. A status you noted for Vertex AI, such as message threads or web fetch being unsupported, describes Vertex AI. Look up each feature again for the Anthropic managed offering before you write code against it.